**Three chores that threaded code can skip**

Hand-written code for Claude's message threads (beta) has three recurring jobs. It must set the `message-threads-2026-08-12` beta header, choose between creating and continuing the server-side conversation, and trim later requests down to the new messages without `system` or `tools`. All three are done by the SDK thread helper. It treats the opening turn as the create request, treats each following turn as a continue request, and puts the header on whatever request uses the thread.